Sofia, a QA engineer, finds that Claude Code's Remote Control will not work in her team's dev container. Opening `devcontainer.json`, she sees a block that a teammate added:

```json
"containerEnv": {
  "CLAUDE_CODE_DISABLE_NONESSENTIAL_TRAFFIC": "1",
  "DISABLE_AUTOUPDATER": "1"
}
```

The `containerEnv` object is where environment variables go when they should apply to every Claude Code session in the container. `DISABLE_AUTOUPDATER` prevents Claude Code from auto-updating after install. `CLAUDE_CODE_DISABLE_NONESSENTIAL_TRAFFIC` opts out of telemetry and error reporting, and it has a side effect that explains Sofia's problem: it also disables feature-flag evaluation. Remote Control and other features that need feature-flag fetching depend on that evaluation, so sessions in a container with this variable set can't use them. The team has to weigh that trade-off before keeping the line.